Every night a PHP job at a ski resort has Claude compile a lift-status summary. The operations lead wants the job to name the exact revision of the assistant that she tested, while a daytime chat page only needs to name the assistant.

Agents in Claude Managed Agents are versioned, and the PHP SDK lets a session reference its agent in either way. The chat page passes the ID alone:

```php
$session = $client->beta->sessions->create(
    agent: $agent->id,
    environmentID: $environment->id,
);
```

The nightly job uses the typed form, which carries the version as well as the ID:

```php
$session = $client->beta->sessions->create(
    agent: BetaManagedAgentsAgentParams::with(id: $agent->id, version: $agent->version),
    environmentID: $environment->id,
);
```

The `::with()` call as written needs PHP SDK 1.0.0 or later. In both forms the agent must already exist.